**Session event endpoints in Managed Agents on Amazon Bedrock**

List Events, Send Events and Stream Events are the three session event endpoints of the beta Managed Agents API on Amazon Bedrock. List Events lists a session's events, Send Events sends events to the session, and Stream Events streams the session's events. Every path contains the session's identifier as `{session_id}`.

```
GET  /anthropic/v1/sessions/{session_id}/events          List Events
POST /anthropic/v1/sessions/{session_id}/events          Send Events
GET  /anthropic/v1/sessions/{session_id}/events/stream   Stream Events
```